`RULE_REVIEWS.json` is the review-stage artifact of the Code Modernization plugin. It shows how many flagged business rules a person has decided, marking each as confirmed, wrong or needs discussion, and how many remain open. The brief stage has `MODERNIZATION_BRIEF.md`, which carries an approval block to be signed, and `modernize-status` checks whether it has been. The harden stage has two artifacts: `SECURITY_FINDINGS.md` and `security_remediation.patch`.